One week was the deployment time for each of Rakuten's specialist agents, by the account of Yusuke Kaji, the company's General Manager of AI for Business. Apps, proposal decks and spreadsheets were among their outputs, produced in sandboxed environments, and their long-running tasks covered five functions: engineering, product, sales, marketing and finance. Rakuten ran these agents on Anthropic's Claude Managed Agents.